**Q: Say I ask for a brand-new fractions lesson and want leveled handouts with it. That needs both `k12-lesson-plan-creation` and `k12-lesson-differentiation`, right?**

It needs only the first. The `k12-lesson-plan-creation` skill in Anthropic's anthropics/k12-teacher-skills repository treats a new lesson that asks for differentiated, tiered or leveled materials as one planning request. It produces those materials inside the lesson package, and its description says "do not also invoke k12-lesson-differentiation."

The deciding question is whether the lesson already exists. Your fractions lesson is new, so the planning skill handles the leveled handouts itself. The `k12-lesson-differentiation` skill is for adapting a lesson that the teacher already has.